A real estate platform runs staging and production MCP tunnels in Claude Enterprise for its listings service. While deploying production, the developer sees the setup component fail with 404 and `Tunnel not found`, although the tunnel is listed in claude.ai.

The test is to compare the configured tunnel ID with the one on the tunnel's page, which an Owner opens from **Organization settings > Tunnels**. The ID is `tunnel.id` on Helm and `TUNNEL_ID` in `.env` on Docker Compose.

* If the IDs differ, correct the configured one and run setup again.
* If they match, the setup token belongs to another tunnel, perhaps staging here. Run setup with a new token.

A 404 that carries any other message has different fixes. Use images that passed release verification, and confirm that any forward proxy passes the `anthropic-beta` header.